**Q: My cost spreadsheet assumes cached reads are a tenth of the input price on every Claude model. Where can I double-check that, along with batch rates?**

Check the Pricing page of the Claude Platform documentation (https://platform.claude.com/docs/en/about-claude/pricing). It has the full price list for Claude models, with Batch API discounts and prompt caching rates included.

Your assumption needs fixing, because the cache read price depends on the model. Claude Haiku 4.5 does charge 10% of its base input price: $0.10 against $1 per million tokens. On Claude Opus 5.6 and Claude Sonnet 5.6 the rate is 5%, and on Claude Fable 5.2 it is 2.5%. Batch API requests are 50% off; for Haiku 4.5, that discount covers both input and output.